**Q: I pasted the identical request for sources and figures into a new AI chat and got a different answer. Is something broken?**

Nothing is broken. The variation is sampling at work in Next Token Prediction, the mechanism by which generative AI writes word by word based on what tends to follow what. The exact same request for specific facts can return different outputs in a fresh conversation. Claude Academy's AI Capabilities and Limitations course has learners trigger this on purpose in a probe called "Sampling in action": run the request again in a new conversation, compare the two outputs, and note what stayed consistent and what changed. Sources and exact figures are also where fabrication concentrates, so verify them.